Lena leads platform engineering at a travel booking company that already has a funded Claude Console organization. Three requests have landed on her desk. Her engineers want request limits tailored to their holiday traffic, the finance team wants to be billed once a month, and the product lead wants a person to help with the rollout.

All three lead to the same place. An organization that needs custom rate limits, monthly invoicing, or hands-on support for the Claude API should contact Anthropic for further information. The ordinary way to start is to buy usage credits, a prepaid balance that makes the Claude API and Workbench usable, and Lena's company has already done so. Her next step is to contact Anthropic and say which of these needs apply; any one of the three is reason to get in touch.